`tail -f` piped into `grep` lets you watch a Claude Code mod's debug log lines as they are written. Start the session with `claude --debug-file ./mod-debug.log --plugin-dir ./first-mod`, then open a second terminal and run:

```bash
tail -f ./mod-debug.log | grep first-mod
```

The first half follows the log file, and the second half keeps only the lines containing the mod's name, here `first-mod`.